A student teacher preparing a two-sheet handout wants what she sees on screen to match the paper, with the sheets in an order she can follow.

On the Design canvas that Anthropic's `k12-lesson-differentiation` skill has Claude build, every printed page is its own artboard. An artboard here is a fixed US-Letter frame of 816 × 1056, and there is one for each sheet of paper. The artboards are laid out left to right in reading order. Each is named for its document and page number, so her handout's two sheets would follow this pattern:

```
worksheet_group_a-p1
worksheet_group_a-p2
```

The title of each artboard is the document's plain name, such as "Group A worksheet". The skill adds that worksheets "are always fixed pages, never tall or flowing ones", so both of her sheets keep the US-Letter size.